**Decision guide: remote and networked setups on Claude Code 2.1.326**

Claude Code 2.1.326 changed several features that send requests over a network. The questions below sort out which ones apply.

**Does Remote Control run behind a proxy?** If so, confirm that the proxy accepts CONNECT. Remote Control now sends its requests through a CONNECT tunnel, and it stops with an error when the proxy refuses one. Anyone looking for the session debug logs produced under `--verbose` will find them in `~/.claude/child-logs/`.

**Do self-hosted runner sessions lack the `gh` command?** On Linux and macOS, such sessions receive a built-in `gh api` by default. It works via Anthropic, which adds the session's GitHub sign-in if there is one. Keeping it requires no action. To turn it off, use this option:

```
--use-anthropic-gh false
```

**Do any HTTP hooks set length headers?** Entries for `Content-Length` and `Transfer-Encoding` in a hook's `headers` setting are now ignored. Claude Code takes the request's length from the body, so those entries have no effect.

**Does the organization export OpenTelemetry data from Cowork cloud sessions?** The export is now held until a session's first turn, and a session that gets no message sends nothing at all. Because of this, `claude_code.session.count` can fall after the change, which matters when comparing counts from before and after 2.1.326.